**When should OpenTelemetry tracing be set up in a PHP app that calls Claude?**

*I'm new to tracing. My app uses the Anthropic PHP SDK, and I want spans for my Claude API requests. Is there an order I have to follow, or can the setup go anywhere?*

Order matters. Register an OpenTelemetry tracer provider before the first call that should be traced. The tracer provider is the OpenTelemetry object that supplies tracers, which create spans, and a span is the record of one operation. With `$tracerProvider` already built, registration comes first and the `Anthropic\Client` follows:

```php
use Anthropic\Client;
use OpenTelemetry\API\Trace\Propagation\TraceContextPropagator;
use OpenTelemetry\SDK\Sdk;

Sdk::builder()
    ->setTracerProvider($tracerProvider)
    ->setPropagator(TraceContextPropagator::getInstance())
    ->buildAndRegisterGlobal();

$client = new Client();
```

Put this code on a path that runs ahead of the first Claude API request you want to see in a trace.